The IPGeolocation.io MCP Server, ipgeolocation.io's official plugin in the Claude marketplace, has three tools with "bulk" in their names: `bulk_lookup_ip`, `bulk_security_check` and `bulk_parse_user_agent`. Its listing says that bulk operations in this MCP server use a default cap of 1,000 items per request.